**`action_count`, `file_edit_count`, and artifact counts**

`action_count` and `file_edit_count` report tool actions and file edits in List User Activity, an endpoint of the Claude Enterprise Analytics API. Under the session counting change of November 20, 2026, those activities counted in the `sessions` object of `chat_cowork_unified_metrics` during the session, and both values could go up or down. Skill and plugin use was handled differently: it counted in `sessions` whether or not the day had a session. Artifact counts could shift between the `chat` object and the `sessions` object.